**How do I list everything attached to a project?**

*First week with the Compliance API on Claude Enterprise. What does the request look like, and how do I get past the first page?*

Send a `GET` to `/v1/compliance/apps/projects/{project_id}/attachments`. Authenticate with a Compliance Access Key that has the `read:compliance_user_data` scope, and set the version header:

```bash
curl --fail-with-body -sS -G \
  "https://api.anthropic.com/v1/compliance/apps/projects/claude_proj_01KGp4eZNug9ri4kE35RSppq/attachments" \
  -H "x-api-key: $ANTHROPIC_COMPLIANCE_ACCESS_KEY" \
  -H "anthropic-version: 2026-10-21"
```

This returns one page. Take the `next_page` token from the response, send it as the `page` query parameter on the following request, and repeat until `has_more` is `false`. A short or even empty page is not the end of the list while `has_more` is still `true`.